**One last reminder, not an error**

Nina, a freelance web developer, ends most Claude Code requests by typing "and run the tests". Nothing has gone wrong at that point. She only wants the nudge delivered for her.

A `Stop` hook runs when the main Claude Code agent has finished responding. To give Claude one more instruction before it stops, the hook returns the text in `hookSpecificOutput.additionalContext`, which is non-error feedback:

```json
{
  "hookSpecificOutput": {
    "hookEventName": "Stop",
    "additionalContext": "Please run the test suite before finishing"
  }
}
```

Claude keeps working and receives the text. Nina sees `Stop hook says: Please run the test suite before finishing` in the terminal transcript.

Her script can read `stop_hook_active`, which is `true` when a stop hook has already continued the turn, and skip the reminder then. When Claude returns structured output that matches a JSON schema, the turn can end even if the hook returns `additionalContext`.